A product owner at a bicycle rental company wants the shared agent never to issue a credit above a set amount. He has written the cap into his team's guidance and plans to repeat it in the agent's main instructions.

The skill-shipping checklist in `CONTRIBUTING-skills.md`, a template in Anthropic's single-agent-loop-kit, would stop both choices at review. His guidance is a skill, which the agent loads on demand. One item reads, "Hard limits are enforced in tools, not only written in the skill." Another reads, "It adds nothing to the system prompt." The system prompt belongs to the central agent team, and nobody else edits it.

He may keep the cap in the skill's text, but the tool that issues credits must also enforce it. That tool belongs to the team that owns the API behind it. The system prompt stays unchanged.